Viktor, a support engineer, keeps a spreadsheet where he rates messages by gut feeling to decide which to open first. He wants that rating computed, with known weights he can adjust.

The TypeScript listener `smart-urgent-detector.ts` in the email-agent demo (anthropics/claude-agent-sdk-demos) runs on incoming mail and scores it with the helper `calculateUrgency(email)`. Points accumulate from four kinds of signal:

- Lowercased subject: "critical" +4, "urgent" +3, "asap" +3, "important" +2, "deadline" +2.
- Lowercased body: "immediately" +2, "by end of day" +2, "urgent" +1, "deadline" +1.
- Sender: `ceo@` +3, `boss@` +2.
- Sent less than an hour ago: +1.

```typescript
if (subject.includes("critical")) score += 4;
if (email.from.includes("ceo@")) score += 3;
return Math.min(score, 10);
```

A day-old email from a `ceo@` address titled "Critical deadline", with no body keywords, scores 9. The final line caps any higher total at 10.